Before a customer sees a fix or a report from this Claude Marketplace vulnerability-hunting offering, a person has reviewed and approved it. Mythos does the hunting in a live build of the application, but the results pass through an engineer's approval ahead of delivery. The reviewer is an engineer at Chainguard, which says the step applies to every fix and report.